Oskar is drawing a system diagram for two business units that use Claude Desktop on third-party (3P). One runs on Amazon Bedrock and the other on Microsoft Foundry, and he's unsure how to draw the arrows for the words that Claude searches for.

The answer for Web Search depends on the inference provider. With Amazon Bedrock, Anthropic does not receive search queries in any of the web search options. With Microsoft Foundry, the Anthropic API, Claude Platform on AWS, Claude Models on Google Cloud (Anthropic managed), or a gateway, the query is part of the conversation content and falls under that provider's data handling. For provider-side search on Google Cloud's Agent Platform, Google's web search page covers it.

For both units, Oskar draws one arrow to the configured search backend and one to the inference provider, which sees each query because the model emits the search call.